**Why a request span's token total can leave out some model runs**

The token usage total on a Claude API request span adds up only the model requests that are its direct children. On the Messages API, a tool that calls a model, such as the advisor tool, puts its model run under the tool span, so those tokens fall outside the total on `anthropic.messages.create`. Per-run usage is available in the OpenTelemetry trace on the span for each individual model run, which is `anthropic.model_request`.